docx-js, the `docx` npm library for generating Word files, defaults to an A4 page, according to Anthropic's docx skill. A US Letter page has to be set explicitly in DXA units, where 1440 equals one inch:

```js
page: { size: { width: 12240, height: 15840 } }
```

Landscape has its own catch. The script should still pass the portrait dimensions and add `orientation: PageOrientation.LANDSCAPE`, because docx-js swaps width and height internally.